The technical lead at a ferry operator wants to run timetable-assistant agents on a server that her own team operates. She looks for a way to begin with self-hosted Claude Managed Agents and finds that the offering isn't open to her account.

Self-hosted Claude Managed Agents requires access, and the way to request it is to contact the Anthropic account team. Access is held by a Claude Console organization.

That second point matters if a colleague has already made the request. Someone who belongs to a Claude Console organization that has access signs in to the Claude Console at https://platform.claude.com and switches to that organization. The lead should first check whether she belongs to such an organization and is simply working in a different one. If none of her organizations has access, the Anthropic account team is the contact.